So that a user can re-authenticate right away, Claude Code limits one class of credential failure to two retries, made after dropping its cached credentials, and then shows the error. The limit covers AWS credentials that won't load on the local machine and a Google Cloud credential that is expired or missing on Google Cloud's Agent Platform. Versions before v2.1.228 spent the whole budget of automatic retries on a failing Google Cloud credential. These failures fall under "Could not load AWS or Google Cloud credentials".